On his first week at a logistics firm, a new analyst hears colleagues mention several names for Anthropic's AI and wonders whether these are separate products. They belong to the Claude model family. Anthropic's article "Claude models explained: choosing the best model for your use case," dated July 24, 2026, described the family as Anthropic's lineup of AI models: Fable, Opus, Sonnet and Haiku. Each of the four balances intelligence, speed and cost differently, and the article said that choosing well means matching the model to the job. When a colleague proposes Haiku for one workload and Fable for another, the analyst is hearing two different trade-offs among those three qualities within a single lineup.